The maintainer of a board-game scorekeeping app asked Claude Opus 4.6 to fix a tie-break bug. The diff repaired it, then reorganized the neighboring functions and introduced a utility class "for future game modes."

Claude Opus 4.5 and Claude Opus 4.6 tend to overengineer in this way. Two rules from Anthropic's anti-overengineering sample prompt hold the work to the request:

```text
- Scope: Don't add features, refactor code, or make "improvements" beyond what was
asked. A bug fix doesn't need surrounding code cleaned up. A simple feature doesn't need
extra configurability.

- Abstractions: Don't create helpers, utilities, or abstractions for one-time
operations. Don't design for hypothetical future requirements. The right amount of
complexity is the minimum needed for the current task.
```

The scope rule covers the reorganized functions, and the abstractions rule covers the speculative class. Under both, the tie-break fix should arrive alone.